**My CI script sends hundreds of requests to Claude. Does the SDK swap the GitHub JWT for an Anthropic token on each call?**

It doesn't. Under Workload Identity Federation (WIF) in GitHub Actions, the Anthropic SDK performs the exchange on the first request and caches the Anthropic access token it receives. Before that access token expires, the SDK refreshes it automatically. Each refresh goes back to the file named by `ANTHROPIC_IDENTITY_TOKEN_FILE` and reads it again, so a newer JWT written there gets picked up. This matters for long jobs: a GitHub-issued identity token expires roughly 5 minutes after issuance, so a job that outlasts the Anthropic token needs the file kept current.